Before retiring little-used in-house add-ons for Claude, a travel agency's platform developer ranks them by usage. The agency's itinerary plugin has faded from the list, and an unfamiliar generic entry has grown.

The ranking comes from the Claude Enterprise Analytics API. For chats reached by its November 20, 2026 session counting change, the API did not get the names of some skills and plugins that Anthropic did not make, such as an organization's own. Get Plugin Usage could show those plugins under the `plugin_name` value `third-party`. In List User Activity, `distinct_skills_used_count` could leave those skills out. In Get Skill Usage, their spend could omit those chats, so `estimated_overage_spend` could be lower and `attributed_list_price` could be lower or `null`.

The developer should handle a `null` price, check the `third-party` entry, and avoid treating a lower figure as proof that an add-on is unused.